**On-demand runners that all stop after about a minute**

Two symptoms together point to a hook that waits for its runner: every on-demand runner stops roughly 60 seconds after the hook begins, and the hook is invoked again for the same session. With a custom `--hook-timeout`, the delay matches that setting instead of the 60-second default. Read the `spawn-runner` hook to see whether it waits, then search the orchestrator's log, where each spawn request should show `timed out after 60000ms, sending SIGTERM to process tree`, the number being the timeout in milliseconds. This concerns Claude Code self-hosted environments, a public beta for Team and Enterprise plans.